Plugins as the feature, CLI as the surface and Engineering as the department: this is how the claude.com changelog classifies its entry on checking whether a change improved or worsened a plugin. CLI stands for command-line interface. The entry filed under those three categories is the one for `claude plugin eval`, the command that scores a plugin's eval suite against Claude Code.